Signing agent tokens on self-hosted Claude Managed Agents takes a private key, and verifying them takes published public keys. From the top of the extracted archive, make a mode 700 directory and a 2048-bit RSA key:

```bash
mkdir -m 700 agent-identity
openssl genpkey -algorithm RSA -pkeyopt rsa_keygen_bits:2048 -out agent-identity/signing-key.pem
```

Then set `CMA_AGENT_IDENTITY__ISSUER` and `CMA_AGENT_IDENTITY__KEY_FILE` and run `./cma-server export-issuer -out issuer-files`, which puts the public keys in `issuer-files/.well-known/`. Avoid repeating these agent identity steps: the key can be overwritten and another published, and MCP servers and gateways then reject the tokens.